**The protocol template inside Anthropic's clinical-trial-protocol skill**

Anthropic's GitHub repository anthropics/healthcare holds a healthcare plugin, and one of that plugin's Claude Code skills is clinical-trial-protocol. Among the skill's assets is a clinical trial protocol template, stored at this path:

```
plugins/healthcare/skills/clinical-trial-protocol/assets/FDA-Clinical-Protocol-Template.md
```

The template presents itself as a suggested format. It is written for Phase 2 and 3 clinical trials that are funded by the National Institutes of Health (NIH) and run under one of two Food and Drug Administration (FDA) applications: an Investigational New Drug (IND) application or an Investigational Device Exemption (IDE) application. Investigators developing protocols for such NIH-funded trials are encouraged to use it. Its preface adds that it may also be useful to others who are developing phase 2 and 3 IND/IDE trials.

The goal it states is to help investigators write a comprehensive protocol that meets a particular standard. That standard is the one outlined in the International Conference on Harmonisation (ICH) Guidance for Industry, E6 Good Clinical Practice: Consolidated Guidance, abbreviated ICH-E6.

Beyond meeting ICH-E6, the preface claims three further benefits for investigators. Using the template is said to help them think through the scientific basis of their assumptions, to minimize uncertainty when outcomes are interpreted, and to prevent loss of data. A fourth benefit concerns the people who review a protocol: according to the preface, a common structure and organization across protocols will make review by oversight entities easier.